**Q: We'd like an on-call Claude in Slack like the one Anthropic's CI team uses. I think we need a Team or Enterprise plan and our org owner's help. Correct?**

Correct on both points. The steps in Sachin Malhotra's August 18, 2026 article start with a Claude Team or Claude Enterprise plan. The organization owner adds Claude to the on-call Slack channel via Claude Tag. That owner also helps connect Claude in the channel to the appropriate connectors and GitHub repo, and sets up Claude Code Remote. Your team then adds Claude to the incident channel and instructs it to monitor for incidents and immediately triage them.